After an apply, Ravi, a release coordinator, wants to note in his team's change log which revision of their Claude instructions is newest and when it last changed. He asks what Terraform reports back.

The `anthropic_beta_skill` resource of the Anthropic Terraform provider manages a Claude skill, a directory of files with a `SKILL.md` at its root, and it exposes seven read-only attributes. `latest_version_id` is the ID of the newest version, and `updated_at` says when the skill's latest version was last updated. Those two answer Ravi's question. The others are `id`, the skill's unique identifier; `created_at`, when it was created; `type`, the object type; `source_sha256`, the hashes of files uploaded from disk; and the top-level `source`, which says where the skill comes from and is `custom` for a skill that Terraform manages.

```terraform
anthropic_beta_skill.example_beta_skill.latest_version_id
```